**Pull requests, commits and lines of code: how far to trust each Claude Code metric**

Claude Code emits telemetry, meaning usage data exported as OpenTelemetry metrics, and three of those metrics describe development output. The Claude Code ROI guide in the anthropics/claude-code-monitoring-guide repository does not treat them as equals. It assigns each one a reliability rating.

| Metric | What it counts | Rating |
|---|---|---|
| `claude_code.pull_request.count` | Pull requests (PRs) created during Claude sessions | High |
| `claude_code.commit.count` | Commits made with Claude assistance | Medium |
| `claude_code.lines_of_code.count` | Code additions and modifications | Low |

Pull requests rank first because the guide regards them as a strong indicator of feature completion and development velocity.

Commits fall in the middle because their number depends on habit. Some teams commit frequently and others commit in large batches, so the count reflects a team's practice as well as its output.

Lines of code come last because the figure can be misleading. The guide's example is refactoring, which may reduce the line count while improving the quality of the code.

A warning applies to all three. The guide states that its metrics and examples were generated from limited sample data and hypothetical scenarios, and that workflows vary significantly with team practices, project types, developer experience and organizational culture. Frontend development patterns differ from backend API work, for instance, and senior developers may use Claude for architecture review while junior developers focus on implementation assistance. The guide therefore asks each organization to define productivity in its own context: Claude Code supplies the measurement tools, and interpretation depends on the team's goals and workflows.